**First-response timing in the Ruby MCP tutorial client**

The first response from `client.rb`, the Ruby client in the Model Context Protocol (MCP) tutorial "Build an MCP client", might take up to 30 seconds to return. During that time the MCP server initializes, Claude processes the query, and tools are executed. The delay is normal, and the process should not be interrupted while it lasts. Responses after the first one are typically faster.